The line "Adds the call-prep command." that someone reads in claude.ai's version history was written by whoever uploaded that plugin version, and the Claude Enterprise Plugins API keeps it as supplied. The API also records the uploader, for instance an `api_actor` together with its `api_key_id`. Alongside the fields that mirror a plugin's served version, the `plugin_version` object reports the text as `release_notes` and the uploader as `created_by`.